**Q: I'm new to the Anthropic TypeScript SDK. Is there something better than reading error message text to tell errors apart? And anything structured about a response stopping?**

Two back-to-back releases covered those needs. Version 0.81.0 (2026-03-31) added a `.type` field to `APIError`, and its purpose is identifying the kind of error. A day later, version 0.82.0 (2026-04-01) added structured `stop_details` to message responses.

Keep the locations straight: `.type` is on the `APIError`, whereas `stop_details` is on the message response. If either is missing in your project, look at the installed version of the Anthropic TypeScript SDK. The error field dates from 0.81.0, and 0.82.0 is the earliest release with both additions.